# Briefing: Zapier's AI adoption with Claude Enterprise

**The company.** Anthropic's Claude Enterprise case study describes Zapier as the leading AI orchestration platform. Zapier is fully remote, works across global time zones, and has 8,000 app integrations to manage. It uses Claude to spread AI adoption through the whole company and to raise the productivity of its remote-first team. According to the case study, it needed AI tools that suited a distributed way of working while keeping its high standards for automation and efficiency.

**Reported results.** The case study gave three headline figures:

- AI adoption reached 89% across all employees, the highest level in Zapier's history.
- More than 800 AI agents were deployed internally, a number larger than Zapier's employee count.
- Anthropic app usage grew 10x year over year.

**The March 2023 push.** Zapier adopted a strategy it called "Code Red" in March 2023. Normal business operations were paused so that the whole company could hold an AI hackathon. The team, 360 people, produced 150 ideas and 60+ submissions.

**The guiding question.** Reid Robinson, Lead Product Manager of AI at Zapier, described the company's approach as asking, "What would you do if you could run Claude in your sleep?" The case study credits this mindset with leading Zapier to agent-based workflows, meaning workflows in which Claude operates autonomously across multiple systems. The work that these agents handle ranges from content generation to customer research.